**What do good gotchas look like?**

**Q:** Someone told me to add "gotchas" to my Agent Skill. Can you show me concrete ones?

**A:** Gotchas are facts about your environment that defy reasonable assumptions. Here is a sample section for `SKILL.md`, the skill's main instruction file:

```markdown
## Gotchas

- The `users` table uses soft deletes. Queries must include
  `WHERE deleted_at IS NULL` or results will include deactivated accounts.
- The user ID is `user_id` in the database, `uid` in the auth service,
  and `accountId` in the billing API. All three refer to the same value.
- The `/health` endpoint returns 200 as long as the web server is running,
  even if the database connection is down. Use `/ready` to check full
  service health.
```

The three entries cover a filter that queries need, one value that goes by three names, and an endpoint whose success response can mislead. Each corrects a mistake the agent would make without being told.